**Q: I want Claude to update our GitHub Projects v2 board from a Claude Code cloud session. I figured the GraphQL 403 was about permissions, so I plan to set my own `GH_TOKEN`. Will that get past it?**

It won't. The block comes from the GitHub proxy, which carries GitHub operations in Anthropic-hosted cloud environments and rejects requests to GitHub's GraphQL endpoint. That restriction covers every request passing through the proxy, whatever credentials you supply, so a `GH_TOKEN` you set yourself receives the same 403.

For APIs with a REST form, the fallback is `gh api repos/{owner}/{repo}/...`. Projects v2 is one of the GitHub APIs that exist only in GraphQL, and Claude can't reach those through the proxy.